**Q: I'm building a retrieval tool in Ruby and want to pass back search results and documents. When did the SDK start supporting those, and the 1M context beta?**

The Anthropic Ruby SDK added these over four releases in 2025. Search result content blocks were listed twice: version 1.2.0 (2025-07-18) added support for them, and version 1.5.0 (2025-08-08) listed them again as its feature. Version 1.6.0 (2025-08-12) added the `context-1m-2025-08-07` beta. Version 1.9.0 (2025-09-10) added support for documents in tool results. For your tool, documents in tool results are the latest of these additions, so 1.9.0 is the first release that comes with all of them. Keep in mind that `context-1m-2025-08-07` was added as a beta.